**Decision Guide: Which Skill in the Couchbase Plugin for Claude Fits the Task?**

The Couchbase plugin in the Claude marketplace pairs the Couchbase MCP server, its link to a live Couchbase cluster, with skills for particular tasks. The descriptions in its listing indicate which skill suits which situation.

**The server is installed, but the connection fails.** This case belongs to `couchbase-mcp-setup`. The skill guides a user through configuring the Couchbase MCP server in their coding agent, and it also concerns the `CB_*` environment variables.

**You have a data question in plain English.** Choose `couchbase-natural-language-querying`. It turns the question into a read-only SQL++ query, grounded in the live cluster's schema, sample data and indexes. It then runs the query and returns the results.

**A query is slow.** The skill for this is `couchbase-query-optimizer`, which diagnoses and tunes slow Couchbase SQL++ / N1QL queries. It is meant for questions about query performance, EXPLAIN plans, IntersectScan, PrimaryScan, or why an index isn't being used.

**You are deciding how to structure documents.** Here the match is `couchbase-data-modeling`. It designs document models, chooses document boundaries and picks access patterns for Couchbase, and it grounds those choices in real cluster data via the MCP server.

In short, connection trouble goes to the setup skill, questions about the data go to the querying skill, performance questions go to the optimizer, and design questions go to the modeling skill.